Analytics for a Zoom meeting or webinar recording come from two endpoints, one for a summary and one for details. The Zoom plugin's granular scopes reference (Anthropic's knowledge-work-plugins repository) ties the summary to `cloud_recording:read:recording_analytics_summary` and the details to `cloud_recording:read:recording_analytics_details`. Recording settings likewise take two granular OAuth scopes: changing them needs `cloud_recording:update:recording_settings`, and reading them needs `cloud_recording:read:recording_settings`. Each of these four names also exists in an `:admin` and a `:master` form.